Looking at the default workspace in the Claude Console, a developer at a chess-coaching site finds no member list and so no way to check whether she's on it. She wants a credential there for a game-commentary prototype.

The default workspace on Claude Platform has no member list. Organization developers and admins can create personal keys and workspace keys there, so her organization developer role is enough.

In other workspaces, a workspace key, the legacy type of Developer API key that acts as no one, follows workspace roles. A Workspace Developer, Workspace Limited Developer, or Workspace Admin in that workspace can create it. Organization admins qualify everywhere, since they have the Workspace Admin role in every workspace.

Her prototype is a new integration, so a personal key is the better pick than a legacy workspace key.